Epic's Seth Hain used an Excel analogy to argue against keeping AI away from employees. At Anthropic's "The Briefing: Enterprise Agents," the SVP of R&D asked listeners to imagine an organization that declines to give staff Excel because it doesn't trust that they understand enough math and statistics to analyze data with it. He said he thought everybody would agree this is no recipe for long-term success, and added, "The same goes for AI."